Get Bundle Plugins, the beta Claude API endpoint that returns the Plugin identifiers held by a Claude Tag Bundle, has four specific error codes. Each one arrives with HTTP status 403:

- `api_key_scope_missing`
- `claude_tag_writes_not_enabled`
- `compliance_configuration_restricted`
- `organization_level_scoped_api_key_required`

These four are not the only possible failures. Like any method, the endpoint can also return the Claude API's general HTTP errors.